Why can't a Claude Enterprise member send a second request for a higher spend limit while the first is unanswered? The organization keeps no more than one open request per member. Until that request is resolved, a new one is blocked. Resolution is final in either direction, because the Spend Limits API treats both `approved` and `denied` as terminal statuses. The status that marks the open, blocking request is `pending`.